Once speech input is turned on in Claude Code, it carries over from one session to the next, so there is no need to enable it again each time. Anyone who prefers editing configuration to typing `/voice` can set voice dictation in the user settings file. Tap mode (tap to start, tap again to send), for instance, is written under the `voice` key:

```json
{"voice": {"enabled": true, "mode": "tap"}}
```